Marek is wiring up an internal audit dashboard, and his records hold two similar-looking identifiers for each Claude artifact: one like `claude_artifact_abc123` and one like `claude_artifact_version_abc123`. He has to decide which one belongs in the URL when he asks for an artifact's details.

The Claude API compliance endpoint "Get artifact metadata" is addressed by version. Its path parameter, `artifact_version_id`, is a string that holds the artifact version ID, a tagged ID of the form `claude_artifact_version_abc123`. The shorter form, `claude_artifact_abc123`, is the artifact ID and is not what this parameter expects.

So his request path looks like this:

```
GET /v1/compliance/apps/artifacts/claude_artifact_version_abc123
```

The artifact ID comes back in the response, in the `id` field.